Chat and Cowork sessions that survived only because someone renamed them, pinned them, moved them to a project, or toggled a connector or tool were at risk of permanent deletion shortly after an update to Claude Desktop 6.28899.2 (2026-11-19). Those actions were no longer treated as activity. The safeguard had to be applied ahead of the update: raise all three retention periods to 3650 days in whichever configuration defines them. The keys whose behavior changed were `chatSessionRetentionDays` and `coworkSessionRetentionDays`.